Midway through Anthropic's Agent SDK workshop, which uses the SDK's Python API, Arjun wonders whether his agent's reports would read better on a stronger model. His neighbor has the opposite wish and wants faster replies. Neither knows where the choice is made.

It is one setting: `MODEL` in the workshop's `config.py`. It accepts any model ID that the participant's API key has access to. The workshop lists three:

- `claude-sonnet-4-6` is the workshop's default, described as fast and cheap.
- `claude-opus-4-6` is slower and pricier but gives the highest quality.
- `claude-haiku-4-5` is the fastest and is good for sub-agents, the workers that a main agent hands tasks to.

Arjun, who wants quality, sets:

```python
MODEL = "claude-opus-4-6"
```

His neighbor, who wants speed, would set `claude-haiku-4-5` instead.